Four sections, rendered inline in the chat, make up the review that the BlackRock Advisor Center plugin can produce for a saved portfolio, household or model. The review draws on Advisor Center analytics and covers material such as stress scenarios, fund health, opportunities and a snapshot of the portfolio. The skill that produces it for Claude users is `portfolio-review`.